**Cap controls on the Linked platforms page**

The Linked platforms page in the Claude Console holds a customer's spend cap controls for Linked billing (Claude Platform, beta). A cap limits what an app can bill each month. Members with the Admin or Billing role manage caps as follows:

- **Set or change an app's cap:** click the app, then **Set spend cap** or **Edit spend cap**.
- **Remove an app's cap:** click the app, **Edit spend cap**, then **Remove cap**.
- **Set the default cap:** under **Default spend cap**, click **Set default** or **Edit**.